**The two-call `continue` pattern in the TypeScript Agent SDK**

The `query()` function from `@anthropic-ai/claude-agent-sdk` continues a session through two separate calls. The first call has no session option, so it creates a new session. The second sets `continue: true`, which resumes the most recent session in the current directory and gives the agent full context from the first call. A single-shot `query()` throws after yielding an error result, so the first loop is wrapped in `try`/`catch`.

```typescript
import { query } from "@anthropic-ai/claude-agent-sdk";

try {
  for await (const message of query({
    prompt: "Analyze the auth module",
    options: { allowedTools: ["Read", "Glob", "Grep"] }
  })) {
    if (message.type === "result" && message.subtype === "success") {
      console.log(message.result);
    }
  }
} catch (error) {
  console.error(`Session ended with an error: ${error}`);
}

for await (const message of query({
  prompt: "Now refactor it to use JWT",
  options: {
    continue: true,
    allowedTools: ["Read", "Edit", "Write", "Glob", "Grep"]
  }
})) {
  if (message.type === "result" && message.subtype === "success") {
    console.log(message.result);
  }
}
```